During a configuration review of a city tour operator's itinerary builder, a tester files a bug: one of the safeguard controls on Amazon Bedrock behaves unlike its description in Anthropic's guide. The developer who owns the Claude integration has to decide whether the team misconfigured something and whom to ask.

A gap of this kind may not be the team's error. Enterprise Frontier Safeguards (EFS) on Amazon Bedrock is in beta, and for the length of the beta some controls on Bedrock can differ from what Anthropic's EFS guide says. Data retention can differ too.

AWS is the contact for details on such differences. The developer should send AWS the name of the control and the behavior observed, and ask about data retention in the same message. For setup itself, along with storage, keys and Safety Cases, the team should work from AWS's EFS setup guide.